Gathering a person's finances into a single place, and then letting that person explore them by putting questions to Claude, is the stated purpose of one plugin in the Claude marketplace. The plugin's page sums up the idea in the line "Explore your financial data through conversation". That plugin is Moneytree, and its page is found at claude.com/marketplace/plugins/moneytree.